**Chargeback question: can each product team get API access to cost numbers for only its own workspace?**

Not through IAM scoping on Claude Platform on AWS. The Usage and Cost Analytics API is authorized by two actions, and both are account-scoped:

```text
ListAccountCost    GET /v1/organizations/analytics/cost
ListAccountUsage   GET /v1/organizations/analytics/usage
```

Putting a workspace ARN on either action has no effect, so the grant has to use `Resource: "*"`. That rules out a policy that limits a team's access to one workspace. If you want to track who calls these routes, note that CloudTrail classifies the usage and cost actions as Data events (its class for high-volume, data-plane operations) and not as Management events.